To prevent one Claude Enterprise member's cloud scheduled tasks from starting further runs, there are two options: removing the member from the organization, or stripping every custom role through which they hold the scheduled tasks permission. Blocking the member's network address doesn't accomplish this, because scheduled runs keep starting for users who are shut out by the organization's IP allowlist, the beta feature that limits access to listed IP ranges.